# Questions and answers on the Compliance API and Claude for Microsoft 365

**Can transcripts of Claude sessions in Microsoft 365 be obtained through the Compliance API?**
Yes. Anthropic announced in the Claude changelog that the local session endpoints of the Compliance API are generally available for Claude for Microsoft 365 sessions, which makes the transcripts of those sessions available through the API.

**Does that include Claude sessions in Outlook?**
It does. Outlook is one of four applications that the release covers, and the other three are PowerPoint, Excel, and Word.

**What can an organization build on the local session endpoints?**
Anthropic names two uses, retention and review. The first concerns keeping session records and the second concerns examining them.

**How does this relate to Cowork and Claude Code?**
The changelog says that retention and review can be built on Claude for Microsoft 365 sessions "alongside Cowork and Claude Code." An organization doing that work for Cowork and Claude Code sessions can therefore extend it to sessions in the four Microsoft 365 applications.

**An activity shows an ID. How is the matching name found?**
The name is looked up with a Compliance Access Key, which is the credential for this lookup. That key needs a particular scope, meaning a named permission, and the scope is `read:compliance_user_data`.